**Telling failed connector denials apart**

The HTTP status alone does not always identify why denying a Connector Request failed, since a 400 can carry either `connector_request_approved` or `too_many_connector_requests`. A 403 can carry `sandbox_egress_restricted`, a 503 can carry `block_not_recorded`, and general HTTP errors are also possible. A client reads the specific code from `error.details.error_code` in the response body of Deny Connector Request (`POST /v1/organizations/connector_requests/{directory_connector_id}/deny`). This Claude API endpoint is part of the beta Connectors API, open to Claude Enterprise organizations but not to Claude Platform (Claude Console) organizations or those with HIPAA readiness enabled.